`references/schemas.md` gives the JSON structures for files used by the skill-creator skill, such as evals.json and grading.json. It is the additional documentation listed under the skill's `references/` directory, which is separate from the `agents/` directory of subagent instructions. The skill-creator skill, published by Anthropic in the claude-plugins-official GitHub repository, creates new skills, improves existing ones and measures skill performance.